**Q: My understanding is that Anthropic has Claude try the semantic layer before writing any raw SQL. Have I got that right?**

Yes. The warehouse skill skeleton in Anthropic's June 3, 2026 article "How Anthropic enables self-service data analytics with Claude" labels the semantic layer "REQUIRED first step" and calls it the "mandatory default path" for every data question. The semantic layer is the governed set of measures, dimensions and segments from which queries are compiled. The skeleton's stated reason is that it gives the same numbers as the BI tool, with joins, grain and filters baked in. Raw SQL, written with the help of the skill's reference docs, is the fallback. It is to be used only after the semantic-layer path is shown not to cover the ask.